**Citation `type` follows the kind of source document**

The `type` field of a Claude API citation reflects which kind of document the passage came from. Plain text yields `char_location`, with character indices. PDF yields `page_location`, with page numbers. Custom content, a document given as a list of blocks, yields `content_block_location`, with block indices. One response can contain all three at once when the request includes documents of different kinds, so the value is read per citation, not per response.